**Q: Where does the handbook-updates skill get my handbook's location from?**

It reads it from the plugin's configuration file. The `handbook-updates` skill in Anthropic's employment-legal plugin loads its context from this path:

```
~/.claude/plugins/config/claude-for-legal/employment-legal/CLAUDE.md
```

Three things come from that file: the handbook location, the list of state supplements (state-specific additions that modify handbook sections), and the update cadence. The supplement list is used later in the workflow, when the skill has Claude go through each listed supplement to see how the proposed change affects it. According to the plugin's README, the configuration stored at this path survives plugin updates.